A cost report that needs token counts for every model that touched a Claude API request cannot get them from the top-level `usage` numbers. Those numbers describe just the attempt behind the returned message, and tokens from different models are never added together there. When server-side fallback (the beta feature that retries a refusal on another model) is in use, the place to find a record of each attempt is the `usage.iterations` array.